A volunteer setting up a food-bank shift reminder bot copies the model name from a sticky note into the config file: `claude-sonnet-4.6`. The API key is valid and the message is well formed, yet the Claude API replies 404 Not Found.

The dot is the problem. A typo in the model ID is a cause of 404 (`not_found_error`), and this ID uses a hyphen between the 4 and the 6. The correct value is `claude-sonnet-4-6`:

```json
{"model": "claude-sonnet-4-6"}
```

Retrying the dotted form will not work, because a 404 is not retryable. If the hyphenated ID also returns 404, spelling is no longer the issue; a model that is not available to the organization gets the same response. Calling `GET /v1/models` shows which models the food bank's organization can use.